Pressing ⌘K on a Mac or Ctrl+K on Windows in Claude Academy starts a question to Claude, which the learner types and sends with Enter. The current page and the learner's course progress may shape the reply. The shortcut does the same thing as clicking the "Ask Claude" button. For Team and Enterprise users it works after an owner has enabled Claude in Academy, and they need to be signed in with the account that belongs to that organization.